Claude Cowork depends on a virtual machine (VM) to run shell commands for tasks on your computer, and not every computer is able to run one. For organizations that deploy Claude Desktop with their own model provider, a computer without VM support doesn't stop Cowork tasks altogether. Claude continues to run tasks on that machine, but those tasks have no shell commands available.